A migration plan for a laundromat chain's machine-status chatbot has two lines: remove the helper that saves the identity token to a file, and fetch the token in code. Nobody listed any work in the Claude Console.

The plan needs a third line. The chatbot uses Workload Identity Federation with Idira Secure Workload Access (SWA). In the file setup, spiffe-helper fetches the JWT-SVID (a short-lived JWT carrying a SPIFFE ID), and SWA identifies spiffe-helper itself. With a token provider, a function the Anthropic SDK calls to fetch the JWT-SVID from the SWA Agent, the federation rule must match the workload's SPIFFE ID. That ID can differ from spiffe-helper's.

Compare the rule's `subject_prefix` with the chatbot's own ID and update it if they differ. A mismatch surfaces as a `401` `authentication_error`, with the reason `match_subject_prefix` on the Console's **Authentication events** tab.